`claude-memory` is an IndexedDB database that Claude for M365 uses only with a Claude account sign-in, and only when memory is on. It holds notes that Claude saves for use in later conversations, such as the user's role, their feedback on Claude's work, and details of their projects. A note can include content from a document Claude read. Each note has a file name, its text, the user's ID, and the time it was last changed. The database is scoped to one user.